**Treating bash tool commands as untrusted**

Whatever shell command Claude requests through the bash tool is executed by the application, in a session the application owns. No requested command should be assumed safe; each one counts as untrusted input. Two choices about the session follow. The account running it should be the user with the fewest privileges that can complete the task. The place it runs should be a container, a virtual machine or a similar isolated environment.